The `sync_status` of a plugin marketplace reports the outcome of its most recent synchronization in the Claude Enterprise Plugins API. Six values exist: `success`, `in_progress`, and the four failure values `failed_content`, `failed_transient`, `failed_auth` and `failed_limits`. Before any synchronization has been attempted, the field is `null`. A marketplace whose `source` is `manual` never has an attempt, so its value remains `null`.